# Decision Guide: What Changes Between HTTP and STDIO in MCP

Teams implementing the Model Context Protocol (MCP), specification 2026-07-28, often ask which rules depend on the transport. Authorization does, while statelessness applies either way.

**How should credentials be handled?**

| Situation | Guidance |
| - | - |
| HTTP-based transport | SHOULD conform to the MCP Authorization framework, which is provided for use with HTTP |
| STDIO transport | SHOULD NOT follow that framework, and retrieves credentials from the environment instead |
| Client and server want their own scheme | They MAY negotiate custom authentication and authorization strategies |

**Can the server carry context from one request to the next?** No, on either transport. MCP is stateless: a request contains all the information needed to process it, and the server handles it independently, inferring no state from previous requests on the same connection or stream.

**Does one STDIO process equal one conversation?** It does not. An open connection such as a STDIO process is not a conversation or session, and a client may interleave unrelated requests over it. The server must not read process or connection identity as evidence that a conversation is continuing.

**When should a client start and stop the stdio process?** Clients SHOULD NOT tie the lifetime of the stdio process to an individual task, thread or conversation. A client that launches a process when a chat thread opens and ends it when the thread closes goes against this guidance.

**May the server insist on the same connection for related work?** Servers SHOULD NOT require a client to reuse the same connection or process for related operations. They SHOULD also be ready for requests associated with multiple tasks, threads or conversations.